**Document Q&A and multi-agent orchestration on Databricks**

Answering questions from documents and orchestrating several agents are two needs that Databricks Agent Bricks address. For document Q&A there are Knowledge Assistants (KA); for multi-agent orchestration (MAS) there are Supervisor Agents. When Claude is asked to create either one, the relevant skill in the Databricks plugin from the Claude plugin marketplace is `databricks-agent-bricks`.